How many Claude Design projects were listed for migration to claude.ai artifacts when a HIPAA organization member saw the statement about the move and chose to go ahead? The Compliance API answers with the size of the migration's list at the time of the choice. This is not necessarily the number displayed on the member's page, which may have included more projects, and no number is reported if no list existed. The value is `project_count`, found on `design_project_statement_accepted` activities from `GET /v1/compliance/activities`.